**Per-directory skills in Claude Code**

A per-directory skill is a Claude Code skill defined inside a subdirectory and scoped to that subdirectory's own stack. Skills give Claude procedures for a specific area, and any subdirectory can define them. They live in a `.claude/skills/` folder within the directory, for example `packages/api/.claude/skills/`. Such a skill loads on demand, at the point when Claude determines that it is relevant to the work.